`base` is the optional string field in a custom Claude Code theme file that names the built-in preset the theme starts from. It accepts six values: `dark`, `light`, `dark-daltonized`, `light-daltonized`, `dark-ansi`, and `light-ansi`. The default is `dark`. Color tokens that the theme's `overrides` object does not list fall through to this preset.

```json
{
  "base": "light"
}
```